**Q: I already have connectors set up on my claude.ai account. I figured Claude in Slack is limited to whatever the admins connected, so mine are useless there, correct?**

Not correct. Claude Tag, Claude's Slack product for Team and Enterprise plans, can also draw on the connectors on your own claude.ai account, known as personal connectors. Two conditions apply: you have to allow it first, and Claude uses them for your own requests. They stay separate from the configuration that an Owner or Claude Tag admin sets for Slack, a workspace, or a channel. In a channel, then, your requests can reach both the admin-connected services and the personal connectors you've permitted.